**Q: Am I right that HubSpot's v3 CRUD endpoints work the same way for deals as for contacts, and even for custom objects?**

Yes. The hubspot-api skill's endpoint reference in Anthropic's claude-tag-plugins repository states that the v3 object endpoints under `/crm/v3/objects/{type}` have the same shape for every listed type: `contacts`, `companies`, `deals`, `tickets`, `products`, `line_items`, `quotes`, `calls`, `emails`, `meetings`, `notes`, `tasks`, `communications`, `feedback_submissions`, `leads`, `goals`, `orders` and `carts`. Custom objects follow the same shape and are written as `2-<n>` or `p_<name>`. Only the `{type}` segment of the path changes, so listing deals and listing contacts look like this:

```
GET /crm/v3/objects/deals
GET /crm/v3/objects/contacts
```